Skipping a tool does not mean ignoring the call. If a Python manual streaming loop on the Claude API finds that a parsed input has the wrong shape, such as a missing `contents` string, it leaves the tool unexecuted and responds to `block.id` with a `tool_result` flagged `"is_error": True`. The rejected arguments go back as serialized JSON under the key `INVALID_JSON`.

```python
args = block.input
if not (isinstance(args, dict) and isinstance(args.get("path"), str)
        and isinstance(args.get("contents"), str)):
    tool_results.append({"type": "tool_result", "tool_use_id": block.id, "is_error": True,
                         "content": json.dumps({"INVALID_JSON": json.dumps(args)})})
    continue
```